**Runbook: the monthly storage audit for Claude Files API uploads**

Purpose: find out what the organization holds in the Files API, where files are stored for reference by `file_id` in Messages API requests, and remove what is no longer wanted. Total storage is 1 TB per organization. Listing and deleting are free.

Prerequisites: the Anthropic Python SDK at 0.124.0 or later. Call `client.files` without a beta header. The Files API does not exist on Amazon Bedrock or Google Vertex AI.

**Step 1. Print the full inventory.**

```python
import anthropic

client = anthropic.Anthropic()

for f in client.files.list():
    print(f"{f.id}: {f.filename} ({f.size_bytes} bytes)")
```

Write no paging logic here. Looping over the result makes the SDK walk through all pages for you.

*Warning:* do not change the loop to `client.files.list().data`. The `.data` attribute holds the first page and nothing more, so an audit built on it would undercount whenever there are further pages.

**Step 2. Inspect any ID you are unsure about.** The single-file lookup is called `retrieve_metadata`:

```python
file_info = client.files.retrieve_metadata("file_011CNha8iCJcU1wXNR6q4V8w")
print(file_info.filename, file_info.mime_type)
```

`filename` gives the name and `mime_type` gives the MIME type. Use the pair to identify the owning team, and ask that team whether its code still references the ID.

**Step 3. Delete confirmed leftovers.** Hand the ID to `delete`:

```python
client.files.delete("file_011CNha8iCJcU1wXNR6q4V8w")
```

**Step 4. Report repeat offenders.** A job that leaves files behind every month still holds its upload result while it runs, so it can finish with `client.files.delete(uploaded.id)`, where `uploaded` is the value returned by `client.files.upload`. File a ticket asking for that line.

**Step 5.** Run Step 1 again and attach the output to the audit record.